Putting the unchanging material first is the ordering to aim for when building a Claude API prompt that will be sent many times. An assistant for a product catalog, for instance, would open with its system instructions, frequently used tool definitions, and background or large context. Such stable, reusable content at the start is what prompt caching handles best. After launch, the team should keep analyzing how often requests hit the cache and adjust its approach as needed.